Migrating away from the `computer_20251124` tool takes work in two places. In the request, send no beta header and give the new definition neither a `name` nor a display size. In the agent loop, add handling for member tool calls. The definition to send is `{type: "computer_toolset_20260801"}`. This migration is needed wherever the old type draws a 400, which covers Claude Opus 5.6 and Claude Sonnet 5.6, Claude Opus 5.5 on the Claude API, and Claude Fable 5.2 and Claude Mythos 5.2 anywhere but Amazon Bedrock.